A translation agency's agent handles both short brochure jobs and manuals that run for hours. The developer plans to clean up old conversation history on every job alike.

Context lifecycle levers on the Claude API only pay on a session long enough to need them. Anthropic measured three on an earlier model without preserved thinking: context editing (clearing stale tool results), compaction, and a prune in the agent's own code that shortened large search results.

On a 20-issue triage run they saved little or nothing, and context editing added 73% to the cost. On the long run, compaction saved 32%, pruning saved 39%, and context editing changed nothing.

The manuals are the candidates. On models with preserved thinking, including Claude Haiku 5.5, Claude Sonnet 5.5, Claude Opus 5.5 and Claude Fable 5.2, don't use the prune; use server-side compaction.